After a build directory was wiped, Andrei wants to know exactly which shell command Claude Code ran and which files it touched, so that next time he can look it up directly.

Setting `OTEL_LOG_TOOL_DETAILS=1` adds that detail to Claude Code's OpenTelemetry events. Both `tool_result` and `tool_decision` events gain a `tool_parameters` attribute holding Bash commands, MCP server and tool names, and skill names. Fields such as `full_command` are emitted untruncated, so a long command arrives whole.

`tool_result` events also gain `tool_input`, which holds file paths, URLs, search patterns and other arguments. That attribute is capped: any value over 512 characters is truncated, and the total is bounded to about 4 K characters. For the complete command, Andrei reads `full_command`. These arguments can contain sensitive values, so he filters or redacts them in his backend as needed.